Hundreds of trail reports pile up each season at a hiking guide app, and its developer wants one agent to divide the reading among many helpers and merge their notes into updated route descriptions.

Dynamic workflows in Claude Managed Agents fit this job. The feature lets an agent write a workflow, which is a program that runs many agents and combines what they return, and then start a workflow run, which is one execution of that program. The server runs the workflow in the background.

The feature is in beta on every model, so the developer must send this beta header:

```
managed-agents-2026-04-01
```

She also turns the feature on with the `workflows` setting in the agent's `multiagent` block (`Workflows` and `Multiagent` in the C# and Go SDKs). The header is required whichever model her agent uses.